Noor's Claude research agent already runs its searches and page fetches from sandboxed code on the Messages API, and she wants the raw results to stay there. She is about to write a filter that strips them from each reply, and she worries about deleting content that the next turn needs.

A tool setting does the job. Adding this field to both the `web_search` and `web_fetch` tool definitions keeps their results inside the code execution sandbox and out of the response:

```python
"response_inclusion": "excluded",
```

The Claude Cookbook agentic search harness of June 25, 2026 sets it on `web_search_20260318` and `web_fetch_20260318`, alongside `"allowed_callers": ["code_execution_20260521"]`. Everything else in the response still round-trips, meaning it goes back in the next request: thinking, text, `server_tool_use`, code-execution results, and compaction. In the Python SDK, the harness does this with `model_dump()`.